**The Workspaces pages and Admin API on Claude Platform on AWS**

**Workspaces** is the name of a page in two consoles for Claude Platform on AWS. The AWS Console version lets you create additional workspaces, rename one, or archive one. The Claude Console version supports those same three actions, but only for a user signed in with the Admin role. A third route needs no console at all: the Admin API workspace endpoints create, rename, and archive workspaces through API calls.